**Explicit is better than implicit, so for production I should hard-code the federation credentials in the Anthropic client constructor, right?**

Explicit credentials work, but the recommended pattern for production workloads on Workload Identity Federation is the zero-argument client. In Python:

```python
from anthropic import Anthropic

client = Anthropic()
```

Given no arguments, the Anthropic SDK resolves credentials from environment variables or the active profile. That lets you ship the same container image everywhere and have each environment inject its own values for:

- `ANTHROPIC_FEDERATION_RULE_ID`
- `ANTHROPIC_ORGANIZATION_ID`
- `ANTHROPIC_SERVICE_ACCOUNT_ID`
- `ANTHROPIC_WORKSPACE_ID`
- `ANTHROPIC_IDENTITY_TOKEN_FILE`

Make sure `ANTHROPIC_API_KEY` is unset there, because a leftover key silently overrides federation.